Cloud recording status in the Zoom Video SDK for Linux is passed as a `RecordingStatus` along with an `IZoomVideoSDKRecordingConsentHandler*`, in `onCloudRecordingStatus`. The Zoom plugin's Linux API reference in anthropics/knowledge-work-plugins files two more methods in that recording group: `onUserRecordingConsent(IZoomVideoSDKUser* pUser)` and `onHostAskUnmute()`. Live stream status changes go to a separate method, `onLiveStreamStatusChanged`, with an `IZoomVideoSDKLiveStreamHelper*` and a `ZoomVideoSDKLiveStreamStatus`. All four are members of the callback interface `IZoomVideoSDKDelegate`.

```cpp
virtual void onCloudRecordingStatus(RecordingStatus status,
                                   IZoomVideoSDKRecordingConsentHandler* pHandler) = 0;
virtual void onLiveStreamStatusChanged(IZoomVideoSDKLiveStreamHelper* pLiveStreamHelper,
                                      ZoomVideoSDKLiveStreamStatus status) = 0;
```